**One `tool_result` per pending call, all in one message**

`tool_result` blocks return your tools' output to paused code in programmatic tool calling on the Claude API (code execution version `code_execution_20260120` or later). If the paused response lists several programmatic calls, write one block for each and put them all in the same user message. That message is limited to `tool_result` blocks, so text and other content stay out of it.

```json
{
  "role": "user",
  "content": [
    { "type": "tool_result", "tool_use_id": "toolu_abc123", "content": "[{\"customer_id\": \"C1\", \"revenue\": 45000}]" },
    { "type": "tool_result", "tool_use_id": "toolu_def456", "content": "[{\"customer_id\": \"C2\", \"revenue\": 38000}]" }
  ]
}
```